Roast-profile reports at a coffee wholesaler suddenly lost their origin tables. The day before, a developer had changed the scoring script in Claude's uploaded folder and sent up only that script and the instruction file, expecting the rest to stay as it was.

The folder is a custom Agent Skill, and its files are updated by creating a new version. A version is a complete snapshot of the Skill, not a delta against the previous one. Anything omitted from the upload is not carried over, which is why the newest version has no origin tables. The repair is to upload the full file set, and to do so on every update. In the Python SDK:

```python
import anthropic
from anthropic.lib import files_from_dir

client = anthropic.Anthropic()

new_version = client.skills.versions.create(
    skill_id="skill_01AbCdEfGhIjKlMnOpQrStUv",
    files=files_from_dir("roast_report"),
)
```

The `name` in `SKILL.md` must also match the Skill's existing name.